**Q: How deep can Managed Agents multiagent rosters nest, and does changing the model in the road trip planner change the reviewer too?**

Rosters don't nest. A roster, the list of agents a coordinator can hand work to, is flat: it holds 1 to 20 entries, and an agent on it cannot have a roster of its own (depth limit 1). The road trip planner quickstart has a single entry:

```markdown
multiagent:
  type: coordinator
  agents:
    - ./plan-reviewer.md
```

Its model picker overrides the planner only. The reviewer thread always runs the model stored on the reviewer agent, which `agents/plan-reviewer.md` sets to `claude-opus-5`, whatever the picker shows.